Claude Duet (research preview), the proactive agent that works across the apps connected to your Claude account, names its sources. Whenever it gives you a number or a summary, it tells you which email, file, or spreadsheet the information came from. Open that item to verify what you were told, since Claude Duet can get things wrong during the research preview.